`install_apps.py` handles the optional Install apps stage of m5-onboard, the M5Stack provisioning skill in Anthropic's cwc-makers plugin. It uploads every `.py` file from a source directory through the MicroPython REPL in paste mode, then reboots via `repl_reset`. Root `*.py` files go to `/flash/`, and `apps/*.py` files go to `/flash/apps/`, the folder that the UIFlow firmware's stock launcher scans. When the bundle ships a root `main.py`, the script also sets `boot_option=2` in NVS, the device's stored settings, so UIFlow's launcher doesn't run and that `main.py` takes over the boot flow.